To load all sheets of a workbook as a dict, the call is `pd.read_excel('file.xlsx', sheet_name=None)`, while `pd.read_excel('file.xlsx')` reads only the first sheet. With the data in `df`, `df.describe()` produces statistics, `df.info()` shows column info, `df.head()` previews the data and `df.to_excel('output.xlsx', index=False)` writes it out. These calls belong to pandas, imported as `pd`, which the `xlsx` skill of Anthropic's claude-agent-sdk-demos Excel demo recommends for basic operations, visualization and data analysis.